**When a few minutes of credential use is too much**

Some credentials can't tolerate even a short window of use by an agent you've paused. A database restore of self-hosted Claude Managed Agents can open such a window, since turns left unfinished may pick up again, model and MCP calls included, as soon as the servers start. Closing it means going to the issuing service and revoking the vault credential there, and doing so ahead of restoring the backup.